Keeping one legal matter's files apart from another's is handled by a setting called `Cross-matter context`: unless it is `on`, files from other matters are never to be read. With matter workspaces enabled, output is written to `~/.claude/plugins/config/claude-for-legal/product-legal/matters/<matter-slug>/`, and when no matter is active the user is asked to choose one with `/product-legal:matter-workspace switch <slug>` or answer `practice-level`. In-house users have workspaces disabled by default and work from practice-level context. These rules appear in the `is-this-a-problem` skill of Anthropic's product-legal plugin in anthropics/claude-for-legal.